Epiq Discover, the Claude marketplace listing for the Epiq Discover eDiscovery platform, gives Claude capabilities over projects and data. For projects, the tools can list, create and show an overview. Data Hub files can be browsed, managed and deleted. Search comes in both ad-hoc and saved forms. The tools also cover reports, Early Data Assessment, and the analysis and flagging of email domains.